A Python developer prototyped a CAD-conversion assistant with the SDK's tool runner. Conversions take minutes, and he wants Claude to discuss the next part in the meantime. He searches for a value that his tool function could return to mean "started, not finished," and he tries `@beta_async_tool`.

What he needs is async tools on the Messages API (Claude Opus 4.8 and newer), which are unrelated to Python's async functions, including `@beta_async_tool` and `AsyncAnthropic`. The tool runner doesn't support them. A tool function can't return a running result, the `tool_result` block with `status: "running"`. And when Claude calls `wait`, the runner treats it as an unknown tool and answers with an error such as `Error: Tool 'wait' not found`.

He has to write the tool loop himself and call the Messages API directly. His loop sends running results, tracks the open calls, answers wait calls, and delivers each outcome.